When the PowerShell installer for Claude Code finishes but the `claude` command is missing or reports an old version, add the install directory to PATH, the shell's list of directories for finding commands, and then open a new terminal. Adding that directory is also the answer when Claude Code reports `Native installation exists but ... is not in your PATH`. A shell that cannot locate the command at all prints `command not found: claude` or `'claude' is not recognized`, both of which call for fixing PATH.